# Sample incident review: a wave of failed inclusion proofs

This illustrative review concerns a scheduled `axt-verify run` job. `axt-verify` is Anthropic's open-source verifier for the Access Transparency transparency log (beta, Compliance API).

**Symptom.** The job exited with status `1`, a verification failure. Every new event failed because its inclusion proof did not reproduce the signed root hash.

**First theory, rejected.** The on-call engineer suspected the Compliance Access Key. The evidence did not fit. A key that the API rejects with `401` or `403` before any checkpoint has verified is a configuration error, exit status `2`. A refusal can produce `1`, but the cause is then an inclusion proof refused with `400`, `401` or `403` for an event the Activity Feed served. Here the proofs arrived and did not match.

**Second theory, confirmed.** The host ran an old release. Each leaf entry begins with a byte called the leaf version, which says which set of fields the leaf commits to. A log can hold several versions, and nobody needs to track them per event. The installed release, however, must rebuild the newest version the log writes. A release that cannot rebuild a version fails every event whose leaf has it.

**Actions, in order.**

1. Confirmed that the release was not the newest.
2. Copied the state file, and kept the copy with the failing output.
3. Installed the newest release, which needs Go 1.27 or newer:

```bash
go install github.com/anthropics/axt-verify/cmd/axt-verify@latest
```

4. Ran it on the original `--state` file. The failures cleared.

**When the outcome would differ.** Had the host already run the newest release, or had the failures survived the upgrade, this would be a security finding, reported to the Anthropic account representative or Anthropic support with the state file and output kept.